A workflow job that calls Claude in the anthropics/claude-agent-sdk-typescript repository can reach two groups of hosts: any that GitHub's firewall permits by default, and those named in the repository's own network allow list. Adding another host means editing that list, and the repository's CLAUDE.md says to do so by following the header in the file, which is `.github/egress-firewall.yaml`.